Fresh cache write costs in a tool-heavy Claude API conversation that uses prompt caching can come from old tool results being removed. Removing them invalidates the cached prompt prefixes, so a write charge follows every such removal, and later requests can then draw on the newly cached prefix. The context editing strategy behind this pattern is tool result clearing, `clear_tool_uses_20250919`, available in beta with the `context-management-2025-06-27` header.